**How do I tell whether my budgeted agent finished or just ran out of money?**

Look at the stop reason on the `session.status_idle` event. When a Claude Managed Agents session has a budget (a spend cap set at creation), two stop reasons end the turn. `end_turn` means the agent finished, and `budget_reached` means the cap fired first. In Python with `anthropic>=0.121.0`, stream the events, exit on idle, and read `ev.stop_reason.type`:

```python
BETAS = ["managed-agents-2026-04-01"]
stop_reason = None
with client.beta.sessions.events.stream(session.id, betas=BETAS) as stream:
    for ev in stream:
        if ev.type == "session.status_idle":
            stop_reason = ev.stop_reason.type
            break
print(stop_reason)
```